The Browser Toolset Quickstart in anthropics/claude-quickstarts requires an Anthropic API key in `ANTHROPIC_API_KEY`, Python 3.10+ or Node.js 20+, and an Anthropic SDK that includes the browser toolset helpers. In Python that means `anthropic` 2.0 or later, with the helpers in `anthropic.tools.browser`. In TypeScript it means `@anthropic-ai/sdk` 1.0 or later, with the helpers at `@anthropic-ai/sdk/helpers/beta/toolsets`. `requirements.txt` and `package.json` pin these SDKs. The Python install is:

```bash
cd browser-toolset/python
python -m venv .venv && source .venv/bin/activate
pip install -r requirements.txt
```